# A letter to a developer inheriting our Claude Fable 5.1 prompts

Welcome aboard. Your first project is moving our prompt library to Claude Fable 5.2, and the model ID swap is the small part. Several Claude Fable 5.2 behaviors show up even when neither the code nor the prompt changes. When you carry a prompt over, check six areas: thinking, finishing tasks, code ownership, updates to the user, delegation to subagents, and style rules. Three of them touch files you will open this week.

Start with the router prompt, which ends in "answer directly without deliberating." Claude Fable 5.1 usually follows that instruction. In Anthropic's testing, Claude Fable 5.2 went on thinking despite such a line at `medium` effort and above. Effort is the API parameter that controls thinking depth, and its default for this model is `high`, so our default requests fall inside that range.

Next, read the house style file. It caps every sentence at a fixed word count. Claude Fable 5.2 sticks closely to style rules, and a hard limit of that kind can leave its prose choppy. Read some sample outputs aloud before deciding to keep the cap.

Finally, watch the research assistant from the user's seat. Claude Fable 5.2 can make a long series of tool calls while writing little that the user sees, and it might begin its first tool call without announcing what it intends to do. Our interface shows only the model's text, so those stretches would look like an idle screen.